Noor installed Claude Code with Homebrew. She added this to her settings to slow down her updates, and she still ends up on the newest releases:

```json
{
  "autoUpdatesChannel": "stable"
}
```

The key normally chooses the release channel that Claude Code's background auto-updates and `claude update` follow, but Homebrew installs ignore it. With Homebrew, the channel depends on which cask, or Homebrew package, is installed. The `claude-code` cask tracks stable, a version that is typically about one week old and skips releases with major regressions. The `claude-code@latest` cask tracks latest, the most recent release.

Noor has `claude-code@latest`, so getting stable means using the `claude-code` cask instead. Updating works differently as well: on a Homebrew install, `claude update` defers to `brew upgrade`.